# `Prompt is too long` without a compaction error

`Prompt is too long` can appear in a session of Claude Desktop on third-party (3P) without the words `automatic compaction failed`. In that case, start by checking two of the requirements for your LLM gateway: the one for usage fields and the one for error forwarding. The same first step applies when the session shows the gateway's own request-too-large error.